**Claude vision is image understanding only**

Claude vision is an image understanding capability, available on every Claude model including Claude Opus 5.6. It can interpret and analyze images, for example by comparing two pictures or working through a sequence of document pages. It cannot generate, produce, edit, manipulate, or create images. Sending a photo to the Claude API along with a question fits the feature, while asking for an altered copy of that photo does not.